**Briefing: warranty and liability terms in GPLv3, sections 15 to 17**

**Context.** FFmpeg 7.0.2 appears in THIRD_PARTY_NOTICES.md in the anthropics/skills GitHub repository as third-party software that may be contained in portions of the product. It is listed under the GNU General Public License v3.0 (GPLv3, 29 June 2007), and the notices file carries the license's complete text for that reason. The last three numbered sections allocate risk.

**Section 15, Disclaimer of Warranty.** To the extent applicable law permits, the program has no warranty. Except when otherwise stated in writing, it is provided "as is", with no express or implied warranty, including the implied warranties of merchantability and fitness for a particular purpose. The user carries the entire risk as to quality and performance. If the program proves defective, the user assumes the cost of all necessary servicing, repair or correction.

**Section 16, Limitation of Liability.** Unless applicable law requires it or it is agreed to in writing, no copyright holder, and no other party who modifies or conveys the program as the license permits, is liable to the user for damages arising from use of the program or inability to use it. This covers general, special, incidental and consequential damages, such as data that is lost or rendered inaccurate. The limit holds even if the party was advised that such damages were possible.

**Section 17, Interpretation of Sections 15 and 16.** Where the disclaimer and the limitation cannot be given local legal effect according to their terms, reviewing courts shall apply the local law that most closely approximates an absolute waiver of all civil liability in connection with the program. The exception is a copy that is accompanied by a warranty or assumption of liability in return for a fee.